**Q: Am I right that running the integration tracker export in Anthropic's corporate-legal plugin with no options gives me everything as a CSV?**

Yes. Mode 5 (Export) of the integration-management skill defaults to all sections in CSV. The full command is:

```
/corporate-legal:integration-management --export [--format csv|table] [--section all|consents|contracts|workplan]
```

The export of the post-closing integration tracker is flat, and it comes as either a CSV or a markdown table. The `--format` option picks between `csv` and `table`, while `--section` takes `all` or narrows the output to `consents`, `contracts` or `workplan`. A markdown table of only the consents would be requested like this:

```
/corporate-legal:integration-management --export --format table --section consents
```